**Planning to tune my Claude app over many rounds against a pairwise win rate. Anything to lock down before round one?**

Two things. First, freeze the reference. Save the baseline's outputs to disk once, for example as `baseline/ref/<id>.html`, and in every later round judge the new variant's fresh output against those saved files. Never regenerate them: if the reference changes, "win rate" silently means something different from one round to the next.

Second, fill in the comparative metric on the baseline's own rows with its neutral value, such as:

```
win = 0.5
```

Don't leave it empty, because a primary metric that is missing on the reference variant breaks the report. Both steps apply whenever you hillclimb, that is, iterate on variants to raise the eval score.